**Q: I was planning to hand the grant-rfp-writer skill only our winning proposals, since those are the ones worth learning from. Sound right?**

No, include the losses too. The grant-rfp-writer skill in Anthropic's Small Business plugin takes the opposite view and says that "Losses are more instructive than wins." Its reasoning rests on the debrief, the feedback that can come back on a submission. In the skill's illustration, a debrief reports that the past performance section scored 12 of 40, which tells you exactly what to rebuild. The skill also observes that most organizations file the loss and never read it again.